A freelance integrator is about to build a desk-booking tool on Zoom for a design studio. She has picked the calls she needs and is tempted to guess which permissions her app should request.

The Rooms API reference in the partner-built Zoom plugin (`rooms.md`, in anthropics/knowledge-work-plugins) advises a lookup instead. Scopes are the named permissions an app is granted. According to the reference, Zoom scope names are defined per operation and frequently use granular names, and the exact scopes should be checked on the Zoom API Hub operation page before implementation.

The endpoint tables in `rooms.md` give the method, endpoint, summary and operation ID, with no scope column. She lists her operations, for example `listWorkspaces` and `createReservation`, opens the API Hub page for each one, and notes the exact scopes before she writes the integration.